**Code review: adding a forward proxy to a running MCP tunnel on Helm**

This change to `values.yaml` targets a running Claude Enterprise MCP tunnel that Argo CD manages and that uses the Helm chart's egress policy.

```yaml
setup:
  extraEnv:
    - {name: HTTPS_PROXY, value: "http://svc:secret@proxy.example.corp:3128"}
networkPolicy:
  egress:
    enabled: true
    anthropic: {port: 3128, cidrs: [10.20.0.15/32]}
    mcpServers:
      - {cidr: 10.0.12.7/32, port: 9000}
```

**Credentials in the address.** Remove `svc:secret@`. Both the pod spec and the Helm history store this value. When a forward proxy requires credentials, the preferred fix is a rule that lets the stack through without them.

**Tunnel client missing.** The same `HTTPS_PROXY` entry belongs in `tunnel.client.extraEnv`. Merge it under the existing `tunnel` key instead of adding a second one.

**`anthropic` changed too early.** Pointing `anthropic` at the proxy's IP ranges and port is the approach for a new install. On a running stack, a new value can cut the old pods' connections. Restore the current value until a second egress policy change, and list the forward proxy under `mcpServers` by `cidr` and `port`.

**Incomplete server list.** The first `mcpServers` entry ends the default rule that allows pods in the release's namespace. The `docs-mcp` server runs there (`docs`), so it must be listed:

```yaml
    mcpServers:
      - {labels: {app: docs-mcp}, namespace: docs, port: 8080}
      - {cidr: 10.0.12.7/32, port: 9000}
      - {cidr: 10.20.0.15/32, port: 3128}
```

A stack that didn't use the egress policy would omit `networkPolicy` entirely.

**Rollout.** Turn off Argo CD's automated sync until the result is verified.